**Domain's verified, yet Merge organizations still isn't on our Organization and access page in claude.ai. What else could it be?**

A verified domain is one of two requirements. **Merge organizations**, the section that a Claude Enterprise primary owner uses to link a Claude Console organization under a shared parent, also needs your organization to have a parent organization.

Even with both in place, two conditions hide it: your organization is a hybrid deployment, or your parent organization is enrolled in Centralized Management.

For anyone missing the domain requirement, verification happens in the **Verify your domain(s)** step of single sign-on (SSO) setup. The page itself is under **Organization settings** in claude.ai.